Webhooks for Claude Managed Agents, which notify a registered endpoint of major events such as `session.status_idled`, are available on two platforms: the Claude API and Claude Platform on AWS. Both platforms offer them through the Managed Agents API. The status is beta in each case, and it covers all models that Managed Agents supports, with no difference in model coverage between the two platforms.